Every morning a property-listing company emails its managers yesterday's Claude spending. When someone reruns the report after lunch, the number has grown.

The morning run read data that was still arriving. In Claude Platform's Usage and Cost Analytics API (beta; `/v1/organizations/analytics/usage` and `/v1/organizations/analytics/cost`), data typically lands within 4 hours and can take up to 24 hours. Each response carries `data_refreshed_at`, which marks where complete data ends.

For stable results, set `ending_at` at or before a `data_refreshed_at` value you have already seen. The email job can make one request to read that marker, then send the daily report only once the marker has reached the end of yesterday.

This doesn't make the figures final for accounting. Closed months can still be revised, so when the managers need billed amounts, the invoice is the place to get them.